A translation agency's agent uploads finished documents to client portals. It ran well with the browser in the same container as the application. The team now plans to move the browser to a hosted service and assumes that the folder restrictions on uploads will carry over.

They will not. The agent uses the browser toolset, in beta in the Anthropic Python and TypeScript SDKs, with the shipped file policy: `BetaLocalFilePolicy` in Python or `BetaNodeFilePolicy` in TypeScript. This policy checks paths on the filesystem of the process that runs the SDK, so it protects only a browser that shares that filesystem. Validating `/task/uploads` on the application host says nothing about the same path on another machine.

The team can keep the browser on the shared filesystem, or leave `file_upload` off, which is its default. A remote or hosted browser needs a different approach to confining files.